**Q: How does running Claude in Amazon Bedrock help Panorama with student privacy?**

Anthropic's case study on Panorama, a K-12 education company, credits a combination. Amazon Bedrock's secure and private infrastructure, together with Claude's security features, creates a secure environment where Panorama can analyze student data while complying with district privacy requirements and regulations. John Kennedy, formerly founder and CEO of Mesa (acquired by Panorama in 2023), stated the result this way: “Using Claude in Amazon Bedrock addresses data security concerns completely, ensuring we fulfill our obligation to protect sensitive student information while still delivering powerful AI capabilities.” The word “completely” is Kennedy's own assessment.